`members` and `enrollment` are the two tables that carry the beneficiary side of the claims corpus in the fraud-detection skill of Anthropic's anthropics/healthcare repository. The corpus is the payer's data mapped into the skill's six-table canonical schema. According to the skill's LOAD-CLAIMS.md guide, which walks Claude through onboarding a payer's data, both tables are filled from the payer's member master / 834 enrollment feed. Neither is derived from claims.